`POST /v1/organizations/spend_limit_increase_requests/{id}/approve` approves a member's pending request for a higher spend limit. It does two things: it writes a per-user spend limit for the requester, and it transitions the request to `approved`. The request carries no requested amount, so the admin supplies the new limit as `amount` when approving. This endpoint is in the Spend Limits API, which is available to Claude Enterprise organizations only, and it requires an Enterprise Admin API key with the `write:spend_limits` scope.